Kwame inherited a robotics codebase whose folders have terse names, and he wants Claude to know what lives where and which files matter most.

Two sections in the templates of the claude-md-improver skill, part of Anthropic's claude-md-management plugin, cover this in a CLAUDE.md file, the project's memory file for Claude. The Architecture section describes the project structure so that Claude understands where things live. It uses a directory tree with a purpose comment beside each directory:

````markdown
## Architecture

```
<root>/
  <dir>/    # <purpose>
  <dir>/    # <purpose>
  <dir>/    # <purpose>
```
````

The Key Files section lists important files that Claude should know about, each path followed by its purpose:

```markdown
## Key Files

- `<path>` - <purpose>
- `<path>` - <purpose>
```

Kwame fills in the tree with his real folders and a short comment on each, then lists the handful of files that a newcomer most needs.